**Why an already-registered marketplace and its plugins can stop loading**

Plugins that once worked in Claude Code can stop loading together with the marketplace they came from, if that marketplace's name impersonates an official Anthropic one. Having been registered before such names were blocked gives the marketplace no exemption. The reason is timing: Claude Code examines the name whenever it reads that marketplace's catalog, so the impersonation check also catches existing registrations.